**Claude Code can keep making changes after a buffer overflow**

When a message exceeds the `max_buffer_size` limit in a Python Claude Agent SDK app, the `CLIJSONDecodeError` silences the client but doesn't halt Claude Code, which continues to run and is able to change things further. Whatever tools modified before the error remains modified, possibly including a change from the very call that produced the oversized message. Because no further messages will arrive, an app holding a `ClaudeSDKClient` open should close it by calling `disconnect()`.